Whether Claude Enterprise is delivering results cannot be read from usage counts alone, because a count says that members used Claude and says nothing about what came of it. An admin who wants that answer sets the counts beside the outcomes of the members' work. The counts themselves, which measure the breadth and depth of adoption, are leading indicators.